Capping monthly spend on a third-party app that runs Claude, or cutting the connection altogether, is in the hands of the customer whose organization pays. Confirmation emails usually reach that organization's Admin and Billing members, once when a link is approved and again if they remove it. Platforms in Anthropic's linked billing beta should point customers from their app to the place where these controls live: the Linked platforms page in the Claude Console.